Devin sells commercial cleaning contracts. With a customer conversation open on screen, he wonders how much he must spell out to get it recorded in HubSpot, and whether a short sentence is enough.

In the log-email example of the crm-autopilot skill, from Anthropic's small-business plugin, the user is viewing an email thread and says only: "Add this thread to the deal." The skill identifies this as the email path, its route for logging emails, because the user said "this thread."

It then gathers context by reading the thread for three things. In the example's made-up data, the subject is "Acme Q2 pricing follow-up." The latest message, sent yesterday at 4:12pm by Sarah, reads: "Confirmed, 50 seats at USD 360/seat works. Sending the signed SOW Friday." The primary external contact is `sarah.lin@acme.com`. All three come from the thread rather than from the request.